An e-learning company has Claude draft entire course modules. To dodge dropped connections, the developer splits each module into a dozen small requests and glues the pieces together. No person reads the text until it is saved.

For requests with large `max_tokens` values, the Anthropic SDK requires streaming to avoid HTTP timeouts. That does not oblige the developer to handle events. The SDK can stream internally and hand back the complete `Message` object; in Python, this is `client.messages.stream()` followed by `stream.get_final_message()`.

The result is identical to what the non-streaming call returns:

- `client.messages.create()` in Python
- `client.Messages.New()` in Go
- `client.messages().create()` in Java and Rust
- `client.Messages.Create()` in C#
- `$client->messages->create()` in PHP

Because the object is the same, the code that reads and saves each module needs no changes.